**`/versions/latest/content` doesn't work. Bug?**

*Claude Enterprise Plugins API. `latest` is fine when I look up a version, so I assumed it would download one too.*

That is intended behavior. The download endpoint, `GET /v1/organizations/plugins/{plugin_id}/versions/{version}/content`, accepts only a version ID. Because `latest` lacks the `pluginver_` prefix and is not allowed on this path, it returns `400`.

Resolve the ID first. You can read the plugin and take its `served_version_id` (the version members are served) or its `latest_version_id` (the newest version). You can also call `GET /v1/organizations/plugins/{plugin_id}/versions/latest` and use the `id` it returns. With the Python SDK:

```python
import anthropic

client = anthropic.Anthropic()

version = client.organization.plugins.versions.retrieve(
    "latest",
    plugin_id="plugin_01Hq3vX8kZcN2mB7pR4tY9wL",
)
version_id = version.id
```

Then request the `/content` path with `version_id`.